**Clearing queued messages while interrupting**

An interrupt can do more than abort: it can also cancel messages that are queued or pending dispatch. The Claude Agent SDK for TypeScript gained this in release 0.3.219 under the capability name `interrupt_cancel_queued_v1`. The behavior must be requested explicitly on the interrupt control request, and the opt-in for it is called `cancel_queued`.